**My logger grabs `stop_reason` from the first event of a Claude Messages API stream and always records null. Where is the real value?**

It comes near the end. The message inside `message_start` has `stop_reason: null`, though that event does include `usage.input_tokens`. The final stop reason, such as `end_turn`, arrives in the `delta` of a `message_delta` event, alongside `usage.output_tokens`:

```sse
event: message_delta
data: {"type": "message_delta", "delta": {"stop_reason": "end_turn", "stop_sequence":null}, "usage": {"output_tokens": 15}}
```

Have your logger take the input token count from `message_start`, then read `delta.stop_reason` and the output token count from `message_delta`. The token counts in `message_delta` are cumulative, so record the latest value instead of summing them.